**Can anyone pose as our proxy, given that MCP tunnel payloads are encrypted?**

An attacker could, with two specific items in hand. The proxy is the component in your network that terminates the inner TLS connection from Anthropic. Someone who obtains both your tunnel token and one of your TLS private keys could impersonate that proxy and read MCP request payloads. Handle each of the two as a high-value secret. Under the shared responsibility model for MCP tunnels on Claude Platform, which are in research preview, securing tunnel tokens and TLS private keys is assigned to your organization rather than to Anthropic.